The origin of an Access Transparency transparency log has the form `axt.anthropic.com/<your organization UUID>` and never changes for the life of the organization. Because the string is specific to one organization, two children of the same parent have different origins, each attached to a different log. A shared parent does not give them a common log. The transparency log is Anthropic's beta, append-only, signed record of Access Transparency events, available to eligible customers through the Compliance API.